**Q: Some cells in my single-cell RNA-seq run show only about 150 genes. I'm reading that as a technical failure. Is that a fair reading?**

It is. In Anthropic's bio-research plugin, the single-cell-rna-qc skill's scverse QC guidelines treat very low values, under 200 genes per cell, as a red flag that suggests technical failure. The metric is gene detection, meaning the number of genes with at least 1 count in a cell, and its typical range is 200 to 5,000 genes per cell. Low values indicate poor capture. Gene detection also correlates strongly with count depth, which is the total number of UMIs or reads per cell.